RTMS events, as listed in the Zoom plugin's guide "Retrieve Meeting Details and Subscribe to Events", are different from webhooks and arrive over the RTMS WebSocket. The guide names six. `participant_joined` and `participant_left` fire in real time when a user joins or leaves. `active_speaker_change` gives information on the current speaker. `audio` carries the raw audio stream in PCM, `video` carries raw video frames, and `transcript` carries live transcription.